Tomás sets a goal for his Claude Code session with `/goal` and leaves for the day. He has two worries: his credit balance may run out overnight, and a slow background job may leave the goal waiting forever.

Claude Code 2.1.234 handles both. When a turn dies on an unrecoverable error, such as revoked auth, an exhausted credit balance or a context overflow, `/goal` clears itself with a notice instead of staying armed. When background tasks keep a goal waiting for 30+ minutes, Claude checks in on them instead of waiting indefinitely.

Anyone who doesn't want those check-ins can opt out with an environment variable:

```bash
CLAUDE_CODE_GOAL_CHECKIN_MINUTES=0
```